"Put a file in a request" is the opening module of the Claude Academy course "Give Claude the right context". It contains two lessons. The first, "Send Claude an image or a PDF", teaches how to include those two kinds of file in a request to Claude. The second, "Reuse a file with the Files API", teaches how to use a file again by way of the Files API.